**Using your own command for `@` file autocomplete**

The file suggestions that Claude Code offers for `@` autocomplete can come from a command you provide. That command may be configured in `~/.claude/settings.json`, `.claude/settings.json`, `.claude/settings.local.json`, or the managed settings an organization deploys. The interface and terminal setting that makes Claude Code use it is called `fileSuggestion`.